**If I ask Claude Tag in a channel to pull something through my own connector, will it? And whose access does it use?**

It can, once you allow it. Claude Tag is able to use your personal connectors, the ones set up in your own account, inside a channel for your own tasks, but it won't do so until you've given permission. When it does, the work runs with your permissions, and it's recorded under your name. Allowing this doesn't turn your connector into a channel connector: personal connectors stay outside the channel's configuration, which an Owner or Claude Tag admin manages per scope. The use covers your own tasks, not tasks that other channel members ask for.